Claude Code mods, the small TypeScript functions that change how Claude Code works, ship inside plugins. They are therefore installed and shared like any plugin, and they work in both the Claude Code CLI and the desktop app. A user installs a plugin that includes mods from the Claude directory or by running `/plugin` in the CLI. An author shares a mod by packaging it in a plugin and submitting that plugin to the directory.